Launch day for a board-game rules helper is close, and its lead developer wants to flip the final switch first and finish storage afterward. The product serves Claude to game publishers from a Google Cloud project.

Enterprise Frontier Safeguards (EFS), a beta feature that Google Cloud calls Preview, stores retained prompts and responses in the platform's own Cloud Storage bucket, and its setup runs in the opposite order from her plan. Storage comes first. She saves her buckets, and her key if she made one, through Anthropic's data controls API, then retrieves the settings until every bucket and key has the status `active`. With storage active, she checks that Google's data retention and data sharing settings are off for Claude models in each linked project; new projects start with both off. Enrolling the project that calls Claude, first with Anthropic and then with Google, comes after that.